**In-app surveys in Claude Enterprise**

In-app surveys are the Claude Enterprise feature for gathering a team's own view of its work with Claude. A member encounters one as a short card that appears after a reply, inside the tool already in use.

The default questions center on value. They ask for the most valuable thing the person has done with Claude recently and how Claude changed the time that work took. They also ask which use of Claude a teammate should copy, and what would break or slow down first if the team lost access tomorrow. These defaults are a starting point, since admins can customize questions or remove them. Admins also decide who receives a survey, when it runs, and where it appears.

Results do not wait for a survey to close. Responses show up on the survey page as they arrive, and admins can export them to a spreadsheet.

Anthropic's article of October 28, 2026 set out three points on data handling. First, in-app surveys could now be enabled for organizations that use customer-managed encryption keys. Second, where an organization sets one retention period for all data, surveys and their responses are deleted on that schedule. Third, in-app surveys are treated as the customer's data, and so Anthropic accesses them only as necessary to operate the service.